**Cloud cases without MCP tasks**

MCP tasks, long jobs that a Model Context Protocol server runs itself, are absent from some cloud setups. Expect tool calls without tasks in cases such as Claude Code's cloud scheduled tasks in self-hosted environments, and chats and Cowork sessions in organizations with HIPAA or zero data retention enabled. These are examples rather than a full list. Run a tool that needs tasks from a Claude Code terminal session.